**Agent view in Claude Code: announcement and status**

Agent view is a Claude Code feature that Anthropic announced as available on May 11, 2026. The changelog entry, titled "Agent view is now available in Claude Code," carried the Beta label and listed the CLI, the command-line interface, as its surface. Its text described the feature as a research preview. Agent view is a screen that collects a user's Claude Code sessions into one list so that parallel work is easier to follow.